Bringing the developer docs and the Claude Console together in one place was the purpose of a move that Anthropic announced on November 19, 2025. The earlier address, docs.claude.com, was to forward to a new home next to the Console. That home was a newly launched documentation platform, and its address was platform.claude.com/docs.